Event timings in a Claude Managed Agents (beta) workflow run show when each phase and each thread ran. They do not show what the dynamic workflow, the plan the agent wrote for that run, made those phases and threads wait for. Anyone improving a past run's quality, cost or speed should read the workflow that run used before editing the agent or the client code. The advice stands even when the timings appear to point at a cause.